# Self-test: reading Plugins API error codes

The Plugins API serves Claude Enterprise organizations. When one HTTP status has several causes that call for different handling, the response names the cause in `error.details.error_code`. Try each exercise before reading its answer.

**1. The key holds `write:plugins`, yet a write returns 403 with `sandbox_egress_restricted`. Would a new key help?**

No. The request originated in a sandbox in which Claude runs code, and that sandbox's network access is restricted. Issue the request from outside the sandbox.

**2. An archive download returns 400 with `cmek_key_network_blocked`. What is wrong with the request?**

The code points away from the request. Together with `cmek_key_disabled`, which is also a 400, it reports that the organization's customer-managed encryption key is unavailable. Restoring the key clears the error.

**3. An upload to the library marketplace returns 409 with `skill_name_taken`, and `details.skill_name` is `expense-report`. Name both fixes.**

The plugin contains a skill whose name matches an organization skill. Retry with an upload or a version that has no skill called `expense-report`, or remove the organization skill of that name in claude.ai.

**4. A response has status 400 and an `error_code` that your client has never seen. Should the client crash?**

It should not. New codes might be added, so an unrecognized code gets the handling that its status would get. Here that is the handling for a 400, which generally means invalid input or an operation that does not apply. Quote the response's `request_id` if you contact support.